Management requests for organization webhooks (Claude API, beta) that need the default workspace's customer-managed encryption key fail while Anthropic can't use it, usually with a `500`. An endpoint depends on the key once the key encrypts any of its values, and the reach of the failure varies:

| Request | Endpoints affected |
| --- | --- |
| Get, delete | Those that depend on the key |
| List | All, if any endpoint depends on the key |
| Create, update, replace secret | Usually all |